An operations lead at a research shop keeps an inventory of everything connected to the team's Claude setup. An analyst wants to add a financial analysis plugin, and she needs to record exactly which tools it brings with it.

For the Kepler plugin, which connects a Kepler account to Claude for sourced financial analysis and model building, the Claude marketplace listing shows nine tools:

```
cancel_run
continue_research
continue_waiting
get_run_result
get_workbook_data
is_run_done
list_recent_runs
lookup_company
run_financial_research
```

She can copy these names into her inventory as written. Five of them contain the word "run": `cancel_run`, `get_run_result`, `is_run_done`, `list_recent_runs` and `run_financial_research`. The other four are `continue_research`, `continue_waiting`, `get_workbook_data` and `lookup_company`. The listing at https://claude.com/marketplace/plugins/kepler presents all nine in alphabetical order under the heading "Tools."